`Anthropic::FoundryClient` connects a Ruby application to Claude on Microsoft Foundry. It is part of the main `anthropic` gem, the Anthropic Ruby SDK. Its constructor takes `resource:` and `api_key:`, or `azure_ad_token_provider:` in place of the key for Microsoft Entra ID. As an alternative, set the `ANTHROPIC_FOUNDRY_RESOURCE` and `ANTHROPIC_FOUNDRY_API_KEY` environment variables.

```ruby
client = Anthropic::FoundryClient.new(
  resource: "your-resource",
  api_key: "your-api-key"
)
```